**Upsert by product, and the sum drifts upward**

A city transit agency keeps a small cache of Claude costs keyed by day and product. Each run fetches the past week and updates matching keys. Over time the cached total creeps above what a fresh report shows.

The merge is the problem. The Claude Enterprise Analytics API can first report some recent usage and cost under `product: null`, meaning no known product is attached yet. A later data refresh assigns the product, plus a user if there is one. An upsert then writes the cost under, say, `chat`, while the earlier `null` entry can stay in the cache. The same cost is now present twice.

When requesting recent days again from the cost and usage reports, replace what is stored. For each re-requested day, delete all cached rows and insert the new response in full.